**What should a per-model usage dashboard key on when Fable 5 has fallback enabled?**

*We log the model name from our outgoing request and group our stats by it. Every row says Fable 5. Is that good enough?*

It will be wrong for every turn where fallback kicked in. When Claude Fable 5 refuses a request and Opus 4.8 answers instead, a log keyed on the requested model credits Fable 5 with work that Opus 4.8 did.

Build serving-model analytics, meaning your record of which model really handled each turn, from `usage.iterations` in the final usage record. That field is the reliable per-turn check. The response's `model` field also names the model that actually answered, reporting Opus 4.8 on a fallback-served turn, but base the analytics on `usage.iterations`.